The rollout of the new Claude experience, which merges Claude Cowork and chat, happens in stages, so two accounts on the same plan can see the change at different times. Users don't need to do anything to enable it. On Pro, Max, and Ultra plans, a message box that still shows "Chat" and "Cowork" options means the account hasn't moved over yet. The move is one-way on those plans: after the new experience arrives, the user can't switch back to separate "Chat" and "Cowork" options.